Questions that developers have recently raised most often on the Developer Forum about Zoom Contact Center integrations are collected in one checklist, where every problem is matched with a pattern for answering it. That checklist carries the title "Forum-Derived Top Questions (Contact Center)". It ships as a Contact Center reference inside the Zoom plugin, the partner-built Claude plugin in the anthropics/knowledge-work-plugins repository on GitHub.